A crossword-puzzle publisher has a shell script that creates a fresh container whenever an agent session begins, so that one session's commands run apart from the next. The script is brittle, and its author wonders whether it is needed at all.

The publisher runs self-hosted Claude Managed Agents, the option where the service and the sandboxes both live on your infrastructure. There, workers run the agent's tools, and a worker does not isolate the `bash` tool, which is a real shell with the worker process's permissions and network access. The separation has to come from whatever the worker runs in.

The Docker Compose stack and the `cma-sandboxes` Helm chart both supply it: they start each session's worker in a container or pod of its own. Using either one covers what the script does. A worker started by hand still needs a disposable container or VM with nothing valuable inside.